A partner at a boutique firm has tried AI tools that returned textbook answers, ignoring how cautious his firm is, who signs off on hard calls, and how its documents read. Anthropic's 12 practice-area legal plugins for Claude, each built around a specific legal role, address this at the outset. Every plugin starts with a short setup interview that learns the practice. The interview covers four things: the team's playbook, its escalation chain, its risk calibration, and its house style. The purpose, as Anthropic stated it, is that Claude's answers are tailored for the team and not generic. The interview is part of all 12 plugins, so the partner would go through it whether he chose Litigation Legal, Corporate Legal or another.